# How to write a retry policy for Artifact version downloads

These steps apply to clients of the Anthropic Compliance API endpoint `GET /v1/compliance/apps/code/artifacts/{artifact_id}/versions/{version_id}`, which streams one version of a Code Artifact.

1. **Back off on `503`.** The API cannot serve the content right now, for instance because its upload is in progress or was abandoned. Retry with backoff.

2. **Work out the cause of a `404`.** When the organization's customer-managed encryption key cannot be used, wait until it can and then retry. Otherwise the Artifact does not exist, the API key cannot read it, or the version is no longer kept. Older versions are dropped as new ones are published, so list the Artifact's versions again.

3. **Stop on `422` with error code `file_set_unavailable`.** It appears when the request sets `multi_file_format=zip` (the option asking for a ZIP archive), the version has more than one file, and the API cannot export one file's path. Do not retry.

4. **Switch endpoints for Claude Docs and Claude Sheets.** A multi-file version of either returns `422` `multi_file_unavailable` with or without `multi_file_format=zip`, since it holds only the web page that displays the Doc or the Sheet. Request `GET /v1/compliance/apps/code/artifacts/{artifact_id}/content?multi_file_format=zip` to get the Doc's text or the Sheet's data.

5. **Keep watching after a `200`.** The status is sent before the body finishes, so a later error cuts the body short. A file stored compressed that proves too large once decompressed does this, and so does passing a time limit, as a large ZIP archive can on a slow connection. If a single file has no `Content-MD5` header, a transfer that aborts before its last chunk is the only evidence. Mark that download as failed.